How little can a first prototype get away with? A solo developer of a birdwatching app wants an agent to compile sightings every morning on its own, and would like to add a code repository and reference files only later.

In Claude Managed Agents, the beta feature for this is a scheduled deployment, which starts sessions on a cron schedule. The mandatory pieces are an agent configuration, an environment configuration and a `schedule` (spelled `Schedule` in the C# and Go SDKs). At least one initial event is needed as well, to start each session's work.

Files, GitHub, memory stores and vaults are all optional, so the prototype can skip them. The later plans do affect one early choice: `file` and `github_repository` resources require a cloud environment. A developer who wants those resources should target a cloud environment, not a self-hosted one.